**Decision guide: which Claude model gets a task at EvenUp**

EvenUp, a startup that builds AI for personal injury law firms, assigns each task to a Claude model by asking where a mistake could hide. Anthropic's EvenUp case study names Claude Opus 4.8 as the model handling the deepest reasoning; it gives no version numbers for Sonnet or Haiku.

*If the task is everyday extraction,* it runs on Sonnet or Haiku. Emre Yamangil, EvenUp's Principal Machine Learning Engineer, said that a wrong date is easy to catch, because attorneys and staff can check the source page.

*If polish could conceal an error,* the task goes to Opus. Making sure a document's argument holds together is the main example. In Yamangil's words, "If it builds an argument that's subtly wrong, that mistake looks just as confident and polished as a correct one."

*If the task is planning a draft,* Opus does it. In AI Drafts, EvenUp's drafting product, Opus decides which legal rules apply, what the other side will attack and what the case's throughline is. It then checks those answers for consistency across the whole document a single time.

*If the task is writing a section,* Sonnet takes it, working from the Opus blueprint and following state-by-state rules and conventions written in plain English instead of code. An attorney still reads, checks and signs every draft.

*If the task is totaling what a smaller case is worth on paper,* a single Opus pass proved better. This feature works from records already extracted and validated. On cases under 150 pages, one Opus pass beat a longer chain and lifted accuracy on past medical expense totals by 14 points.